Analytics rows in Claude Code are queued and sent in batches, so some may still be waiting when a session closes. The built-in `telemetry` mod sends those leftover rows from its hook on `session.end`. A separate need, finding out if a person is at the prompt, is met at the other end of the session by its hook on `session.start`.